After adding a tool and starting a new Claude API message thread (beta), an application has to clean its saved history, and not only once. If the model has preserved thinking, the reasoning blocks produced under the old `tools` or `system` value are no longer valid, and including them can trigger a "bound to a different conversation" 400 error. That applies to the create request and to every replay afterward. The model proceeds without that earlier reasoning. The blocks to leave out are those of type `thinking` and `redacted_thinking`.